**Why a Claude role needs store permissions, and when to remove them**

While reviewing access, a cloud administrator at a game studio notices that the role developers use for Claude can subscribe to items in AWS's store. She likes narrow roles and wonders whether she can drop that ability.

With Claude in Amazon Bedrock, the first call to each Claude model in an account can start a subscription to that model through AWS Marketplace. That call needs these permissions:

- `aws-marketplace:Subscribe`
- `aws-marketplace:Unsubscribe`
- `aws-marketplace:ViewSubscriptions`

The account also needs a payment method set up for AWS Marketplace purchases.

The permissions matter only for a model's first use in an account. She can remove them from the permission set (the IAM Identity Center container for the role's policies) once the subscription to each model the account will use is complete. If the studio plans to call another Claude model, its first call needs them too.